Someone on Claude's Free plan who wants to attach two of their own internet-hosted tool servers will run into a cap, because Free accounts get a single custom connector. The feature itself, custom connectors using remote MCP (Model Context Protocol), isn't reserved for paid tiers. Users on Free have it alongside users on Pro, Max, Ultra, Team, and Enterprise, and it works in Claude, in Cowork, and in Claude Desktop.